Comparing four Mythos models side by side is the plan for a mathematics-proof workbench: Claude Mythos Preview, Claude Mythos 5, 5.1 and 5.2. Proof sessions run long, so every candidate must be able to condense earlier work, both in direct calls and in agent sessions.

Only the Claude API covers all four. Its model list for compaction (beta), which summarizes older context so a conversation can continue, is the widest of any platform. It includes Claude Mythos 5.2, 5.1 and 5, and no other platform lists Claude Mythos Preview. On the Claude API, Mythos Preview appears for both the Messages API and Managed Agents.

For direct calls, send the `compact-2026-01-12` beta header and add a `compact_20260112` edit to `context_management.edits`; the trigger defaults to 150,000 input tokens. Sessions on Managed Agents need no opt-in, since compaction is always on there.